**The five effort levels across two Opus versions**

Effort comes in five levels, and Claude Opus 5.5 and Claude Opus 5.6 share all five as well as the default, `medium`. What they don't share is how much thinking a given level yields. Because this is a behavior difference, the API returns no error to point it out. Begin at `medium` on Claude Opus 5.6, then test several levels on the application's own tasks.